**Having Claude Code write a `SKILL.md` for you**

Suppose you want one command that runs the tests and the linter, looks at the git diff, drafts a conventional-commit message and shows it without committing. Claude Code can build that as a skill from an ordinary sentence: "make me a /ship skill that runs the tests, runs the linter, looks at git diff, and drafts a conventional-commit message — then shows me the message without committing". The result is a `SKILL.md` file in `.claude/skills/ship/`. Other recurring tasks use the same wording:

```
make me a /[name] skill that [steps]
```